CLAUDE.md Management is a plugin listed in the Claude marketplace at claude.com/marketplace/plugins/claude-md-management. It offers tools for maintaining and improving CLAUDE.md files, which hold a project's memory for Claude. Its listing names three jobs: auditing the quality of those files, capturing what was learned during a session, and keeping project memory current.